# Handoff checklist: before the SPIRE team passes values to the Claude Console admin

Whoever creates the federation issuer and federation rule for Claude API Workload Identity Federation needs two things from the SPIRE side in `discovery` mode: a working issuer URL and the workload's SPIFFE ID (its `spiffe://` identity URI).

## The issuer URL

- [ ] The SPIRE OIDC Discovery Provider, which publishes the discovery document and JSON Web Key Set, is deployed and publicly reachable. A default SPIRE install omits it.
- [ ] Its `domains` list contains the hostname from SPIRE Server's `jwt_issuer`.
- [ ] It serves HTTPS, with TLS terminated either by built-in ACME or by a fronting load balancer.

```text
domains = ["oidc-discovery.prod.example.com"]

server_api {
    address = "unix:///run/spire/sockets/private/api.sock"
}

acme {
    email        = "platform@example.com"
    tos_accepted = true
}
```

## The SPIFFE ID

- [ ] Every workload that will call the Claude API has a registration entry linking its runtime selectors to a SPIFFE ID. For one that is already registered, record the existing ID.
- [ ] Unregistered Kubernetes pods get an entry, usually selected by namespace and Kubernetes service account. Obtain `NODE_UID` with `kubectl get node <node-name> -o jsonpath='{.metadata.uid}'`.

```bash
spire-server entry create \
  -spiffeID spiffe://prod.example.com/ns/inference/sa/worker \
  -parentID spiffe://prod.example.com/spire/agent/k8s_psat/prod-cluster/NODE_UID \
  -selector k8s:ns:inference \
  -selector k8s:sa:worker
```

- [ ] The parent suits the deployment. The `parentID` above is an agent ID auto-generated for a single node, so cluster-wide matching calls for a node alias as parent.

## What to send

For this example, send `https://oidc-discovery.prod.example.com` as the issuer URL to register, and `spiffe://prod.example.com/ns/inference/sa/worker` for the federation rule's `subject_prefix`.